The `example-skill` template in Anthropic's claude-plugins-official repository supplies a pattern for a good `description`, the SKILL.md frontmatter field that tells Claude when to invoke a Claude Code skill:

```yaml
description: This skill should be used when the user asks to "specific phrase", "another phrase", mentions "keyword", or discusses topic-area.
```

The quoted phrases, the keyword and `topic-area` are placeholders that an author replaces with the skill's own trigger phrases, keyword and subject.